**Upstream error messages on a Claude apps gateway session**

Upstream error messages are a group of errors Claude Code can show on a Claude apps gateway session. The group includes:

- `upstream rejected the request`
- `request too large for this upstream`
- `upstream rate limit exceeded`
- `all upstreams failed (N attempted)`

`capability_rejected: prompt_too_long` also occurs on gateway sessions, but it is a request error and not part of this group.